The opening prompt of Claude Academy's workflow improvement planner asks Claude, in Claude.ai, for an artifact that works as a fill-in planning template. It should request questions on five topics: the current workflow, pain points and bottlenecks, inputs and outputs, what success would look like, and constraints. The prompt should also specify the format, which means clear sections and fill-in-the-blank areas, a file produced on completion that can be given back to Claude, and closing instructions for using the completed template with Claude.